**List organizations (Compliance API)**

List organizations is the Claude Compliance API endpoint that returns every organization covered by the Compliance Access Key making the call.

```bash
curl "https://api.anthropic.com/v1/compliance/organizations" \
  -H "x-api-key: $ANTHROPIC_COMPLIANCE_ACCESS_KEY" \
  -H "anthropic-version: 2026-10-21"
```

The response holds a `data` array sorted by `created_at` ascending. Each record carries `uuid`, `name`, `created_at`, and `organization_type`. The `has_more` and `next_page` fields beside the array support pagination.